**Our inventory check runs in our own Java service as a custom tool. Once it finishes, what exactly goes back to the Claude Managed Agents session?**

A custom tool result event, sent through the session's events API under `client.beta()` in the Anthropic Java SDK. One check comes earlier, though. Look at the call event's `evaluated_permission`: an `ask` must be confirmed before the tool runs, and a `deny` gets neither a run nor a reply.

For a call that passes, build the result, wrap it with `addEvent`, and send it:

```java
client.beta().sessions().events().send(session.id(), EventSendParams.builder()
    .addEvent(BetaManagedAgentsUserCustomToolResultEventParams.builder()
        .customToolUseId("sevt_abc123")
        .addTextContent("17 units in stock.")
        .build())
    .build());
```

Here `"sevt_abc123"` stands for the id of the `agent.custom_tool_use` event that requested the tool, and `addTextContent` carries the tool's output.